A startup developer who depends on `claude-agent-sdk` noticed small new versions appearing and wondered who was cutting them all by hand. Often no one is. The most common release path for the Claude Agent SDK for Python is automatic: every bump of the bundled Claude Code CLI version automatically produces a new SDK patch release.

The trigger is a specific commit pushed to `main`. It updates `_cli_version.py`, the file that records the bundled CLI version, and it carries a message in this form:

```
chore: bump bundled CLI version to X.Y.Z
```

Here `X.Y.Z` stands for the new CLI version. So each time the project moves to a newer bundled CLI, the developer can expect a matching SDK release with a higher patch number.